# Design note: independent judges in a Managed Agents dynamic workflow

This note covers Claude Managed Agents (beta) when an agent uses dynamic workflows: the agent writes a workflow of phases, including prompts for the agents it defines, and a workflow run executes it across several threads.

**Isolation is partial.** A thread has its own conversation history, so one judge does not see another's reasoning in its context. Files are different, because the threads of a run work in the session's single container and share its files. A judge that writes its verdict to disk has made it readable to the other judges. Independence therefore rests on the prompts, which have to keep each judge away from the files of the others.

**Delivering the rule.** The authoring agent writes those prompts, so the rule goes through its system prompt. For example:

```text
Rule: do not open files written by another judge.
For this rule: state this to every agent word for word.
```

Asking for a word-for-word statement also makes the result checkable: search the workflow for the words of the rule.

**What else to inspect in the workflow.** See what its prompts mean by "confirmed" or "passed". Trace each value a phase returns and note any that later phases neither use nor check. Look for phases whose input is a list that may turn out empty.

**Shipping the change.** The system prompt edit goes out through `agents.update()`, which produces a new version with the agent ID unchanged. Existing sessions stay on their starting version, so verify in a new session that pins no version or pins the new one.